Oskar downloaded Anthropic's sample agent projects and looked for one command at the top level that would start everything. He is unsure where the instructions for the email example are kept.

In the Claude Agent SDK demos repository, each demo has its own directory with dedicated setup instructions. Getting one running takes three steps. Oskar first clones the repository and enters it:

```bash
git clone https://github.com/anthropics/claude-agent-sdk-demos.git
cd claude-agent-sdk-demos
```

Next he chooses a demo and changes into its directory:

```bash
cd email-agent  # or excel-demo, or hello-world
```

Finally he follows that demo's README for setup and usage. He needs the Bun runtime (or Node.js 18+) and an Anthropic API key beforehand. The demos are intended for local development only and should not be deployed to production or used at scale.